**Q: Does the Claude Code repo on GitHub have anything for spotting issues that were already reported?**

Yes. Anthropic's anthropics/claude-code repository contains a command file at `.claude/commands/dedupe.md`, and its description reads "Find duplicate GitHub issues". The file is a set of written instructions for Claude. Its opening line states the job: "Find up to 3 likely duplicate issues for a given GitHub issue."

Three is a ceiling, so Claude may come back with fewer. The wording is also "likely" duplicates, meaning probable matches for the issue in question. The rest of the file lays out five numbered steps that Claude is told to follow precisely, plus notes on which tools it may use.